**Q: I've done plenty of amendment reviews by hand, and sequence is everything. What rules does the commercial-legal amendment-history skill use to put the documents in order?**

The amendment-history skill in Anthropic's claude-for-legal commercial-legal plugin gives Claude four ordering rules. First, always establish chronological order before reading content. Second, use execution dates from metadata when they are available. Third, when they are not, look for dates in the document header or recitals, such as "This Amendment, dated as of...". Fourth, confirm the chain using the references that amendments often make to the agreement they modify, for example "this Amendment to the Master Services Agreement dated [X]".